**Server tools and async: supported? What about a running result for `wait` itself?**

Neither works on the Claude API. An async call gets a first `tool_result` with `"status": "running"` and its outcome later, and that pattern is reserved for custom tools that the request defines. Calls to server tools can't be async, and the same goes for calls to tools of the MCP connector.

The wait tool (type `wait_20261101`), which gives Claude a way to wait for a slow result, is excluded too. Don't answer a `wait` call with a running result. While your custom tool works, hold the `wait` call unanswered, then give it an ordinary result such as "A result arrived." in the same message as the custom tool's late result.